Before approving anything new for staff, an IT administrator at a publishing house writes up an inventory of what it exposes. An editor has asked to connect Claude to the company's business data in Omni, so the administrator needs to know how many tools the addition brings and what they are called.

The addition is Omni Analytics, a plugin in the Claude marketplace for asking business questions through Omni's semantic model. Its page has a "Tools" list with 24 entries. The first four are `askOmni`, `getData`, `runQuery` and `runSavedQuery`. Further down come `pickModel`, `pickTopic` and `listBranches`. The listing gives each tool by name only, without a description, so the administrator can record the count of 24 and the exact names, then copy the remaining 17 from the same list.